**For a CLI, I'd normally reach for the device code grant. Does Claude sign-in list that, or client credentials?**

Neither appears. The discovery document for signing in with Claude (beta) lists two grant types, along with one value each for the related fields:

| Field | Value |
| --- | --- |
| `grant_types_supported` | `authorization_code`, `refresh_token` |
| `response_types_supported` | `code` |
| `response_modes_supported` | `query` |
| `code_challenge_methods_supported` | `S256` |
| `authorization_response_iss_parameter_supported` | `true` |

Plan on the authorization code flow with an `S256` code challenge and the response arriving in the query. A CLI app can receive that callback on `localhost`, `127.0.0.1`, or `[::1]`.